**A script can no longer call the model gateway**

Beatriz built a Cowork task in Claude Desktop whose tools call her company's inference gateway and send data to its telemetry collector. Nobody had ever put those hosts on a list, and the calls worked until an update in mid-October 2026.

The change was in `coworkEgressAllowedHosts`, the managed configuration key that lists the hosts tools may reach. In Claude Desktop v2.37337.1 (2026-10-13), four kinds of host stopped being added automatically: the inference provider's, the gateway's, the OTLP collector's (the endpoint that receives OpenTelemetry data), and `api.anthropic.com`. Administrators had to list them if tools call them.

Beatriz sends her administrator the two hosts that her tools use, the gateway and the collector, to add to `coworkEgressAllowedHosts`. A tool that calls `api.anthropic.com` or the inference provider needs its own entry in the same list.